So that a person and an AI can build on one another's ideas, both need editing access to the same material. In one visual workspace, every piece of content is editable by either party, and the AI can apply a precise change without re-streaming the entire answer. Many possible next steps are suggested all along the way so the user is not left stuck. The workspace with these features is Cove, which is built on Claude models.